**Our Owner finished the GitLab configuration on claude.ai. Where do I actually add the plugin project, and what address format does it take?**

Go to **Organization settings** and open the plugins page. If it's titled **Plugins & skills**, select **Add** and then **Sync from GitLab**. If it's titled **Plugins**, select **Add plugins** and then **Sync from GitLab**.

Identify the plugin marketplace, the project that lists your plugins, by its HTTPS URL:

```
https://gitlab.example.com/platform/claude-plugins
```

These steps cover both gitlab.com and self-managed instances, provided the GitLab configuration (the public beta setting holding the access token) is for the host in that URL.